A manufacturer's developer is wiring Claude into an internal tool that answers questions about machine maintenance manuals. During a demo, a plant manager asks whether the questions typed by technicians will end up teaching future versions of Claude. The company is setting up Enterprise Frontier Safeguards (EFS), the beta Zero Data Retention offering for eligible organizations, and the developer wants a precise reply.

Anthropic's position is that it does not train Claude models on enterprise data without explicit permission. The condition matters when repeating the statement: absent the company's explicit permission, its enterprise data isn't used to train Claude models. Retention is a separate question, which EFS addresses: Anthropic doesn't retain prompts and responses for covered Messages API requests, and Sealed Safety Data is written to customer-owned storage. The developer gives the manager both answers.